After Patchstack setup in a JS/Node project, a person may say "done", "next" or "what now?". At that point two answers are useful: the current state of the project's Patchstack setup, and the single action to take now. The Patchstack plugin in the Claude marketplace gives both answers through its skill named "next".